**`pausing` and `paused` in the admin agent listing**

`pausing` and `paused` are the `status.type` values that mark an agent as paused for a self-hosted Claude Managed Agents restore. An administrator finds them by reading every page of this listing before the restore, and on Kubernetes once more just before stopping the servers:

```
GET /v1/agents?include_archived=true
```

Each noted agent gets paused again afterwards. When the listing could only be read after the restore, it lacks later pauses: note what it shows, pause all agents including archived ones, and unpause an un-noted agent only if you're sure it wasn't paused before.